The beta header `managed-agents-2026-04-01` is required for webhooks in Claude Managed Agents. Webhooks tell a registered HTTPS endpoint about major state changes, such as an agent starting to run or waiting for input, and they are in beta on every model, on the Claude API and on Claude Platform on AWS. It is the only beta header listed as required for the feature, and its exact value is:

```
managed-agents-2026-04-01
```